**Q: My understanding is that inventory-planner trims orders near the end of a season, but I can still overrule it if I want to stock up. Is that correct?**

That's correct. Anthropic's Small Business plugin has the inventory-planner skill cap orders at a season end date the owner names, because sizing 60 days of stock at the busy rate six weeks before the rush ends buys a month of stock for a month that will not happen. That stock sits on the shelf until next year at the old cost. The owner can override the cap at any time, with both the capped and uncapped numbers shown. Some items justify carrying over, such as a filter that keeps fine and only rises in price; for others, a slow off-season tail is where cash gets stuck.